**The install finished: which address should be called?**

After `helm install` completes for a Claude Platform MCP tunnel, the end-to-end check is a call that originates on Anthropic's side, either a Messages API request or a Managed Agent session. Build the address from three pieces: a route name taken from the keys of `gateway.config.routes`, the tunnel domain, and the path that the upstream MCP server serves at. A route named `docs` produces `https://docs.<your-tunnel-domain>/<path>`, and the sample `hello-mcp` server, routed as `echo`, answers at `https://echo.<your-tunnel-domain>/mcp`. The general form is `https://<route>.<your-tunnel-domain>/<path>`. MCP tunnels are in research preview.